**Q: I'd love to show per-customer Claude usage on our internal dashboard without anyone opening the Console. Is there an API for that, and does it include the traffic our linked customers pay for?**

Yes on both counts. The Usage and Cost Analytics API reports usage by user profile. In Claude Platform OAuth Linked billing (beta), each customer has a user profile in your organization, which you created to link them, so your back end can pull usage customer by customer.

Its counting matches the Claude Console's. Requests charged to your organization are included, and so are requests that the linked customer pays for. A profile's usage is therefore not limited to what landed on your own bill. You need an Admin API credential to call it.